Marisol runs IT for a logistics firm whose developers open Code sessions from Claude Desktop on Linux build servers over SSH. A few servers lack the packages that Claude Code's sandbox needs. Sessions on those servers show a warning, and the developers keep working anyway. She would rather those sessions stop.

Claude Desktop's configuration has a key for this, `sshHostSandboxUnavailable`. While it is unset or set to `warn`, a session on a host where the sandbox from the organization's policy can't start still runs, shows a warning, and can run shell commands outside the sandbox. Setting it to `refuse` stops Code sessions over SSH on such a host. Marisol should still check the exceptions: if her configuration asks for no sandbox, or if Claude Code managed settings on a host replace her policy, sessions can still run.